"The admin says the build machine is in my list now, but I don't see it," writes Tomás, a data analyst who has had Claude Desktop open all week. A colleague's screenshot confuses him further, because her menu uses a different heading from the one in the announcement.

His administrator added the machine with `sshConfigs`, the key that pre-configures named SSH connections for Claude Desktop users. A connection added this way appears in the environment picker after the user quits and reopens Claude Desktop, so Tomás needs to restart the app. The connection is listed by the name that the administrator gave it, such as **Build server**.

The heading depends on the release. In Claude Desktop 19.28495.1 and later, the connection is under **Other machines**. Before 19.28495.1, it appears under **SSH**, which explains his colleague's screenshot.